`json`, `text` and `code` attachments share one display in a hillclimb `report.html` (claude-api skill, state schema v2): a `<pre>` block. These are values of `kind` on the `Attachment` object, which describes an artifact in the report. Other values render differently. `image` and `svg` appear inline, `html` is placed in a sandboxed scrollable iframe, and `pdf` opens in a scrollable embed through the browser's native viewer.

```json
{ "kind": "code", "ref": "inputs/parser.py" }
```